Grace teaches an evening programming class and is preparing a demo in which Claude does arithmetic with her own functions. Her server is named `calculator`, she registered it under the shorter label `calc`, and she hesitates over which word belongs in the list of permitted tools.

In this Python Agent SDK pattern, the names in `allowed_tools` use the key from the `mcp_servers` dict, not the server's `name`:

```python
from claude_agent_sdk import tool, create_sdk_mcp_server, ClaudeAgentOptions


@tool("add", "Add two numbers", {"a": float, "b": float})
async def add(args):
    return {"content": [{"type": "text", "text": f"Sum: {args['a'] + args['b']}"}]}


@tool("multiply", "Multiply two numbers", {"a": float, "b": float})
async def multiply(args):
    return {"content": [{"type": "text", "text": f"Product: {args['a'] * args['b']}"}]}


calculator = create_sdk_mcp_server(
    name="calculator", version="2.0.0", tools=[add, multiply]
)

options = ClaudeAgentOptions(
    mcp_servers={"calc": calculator},
    allowed_tools=["mcp__calc__add", "mcp__calc__multiply"],
)
```

`create_sdk_mcp_server()` builds an MCP server that runs inside her application. The entries read `mcp__calc__add` and `mcp__calc__multiply`.